"I only need one small automated step today, but next quarter it will probably need a manager's sign-off," says an HR coordinator planning how new-hire requests get handled. She wonders whether starting small will leave room for additions.

Automation Anywhere Code, a Claude marketplace plugin for building Automation Anywhere solutions, addresses this through structure. Its listing states: "Every solution is built inside a Process so it can grow." A Process is the part of a solution that holds forms, approvals, decisions and AI agent steps, and it calls API Tasks and TaskBots for Windows/macOS.

According to the listing, this applies to every solution the plugin builds, so her single step would also sit inside a Process. Approvals like the sign-off she expects are among the things a Process contains, and growth is the reason the listing gives for the design.